Mei teaches piano and uses the Claude Max plan. She described a problem to Fin, Anthropic's AI support bot, was told it would go to a person, and then sat watching the chat expecting someone to join within seconds. Anthropic support does not work as a live handoff; it is asynchronous. For users who have human support access, such as Pro and Max subscribers, Team and Enterprise owners and Console Admins, Fin forwards an inquiry to the Product Support team when the issue needs further investigation or the team's input. A specialist then investigates and answers in the same conversation Mei started. How long that takes varies by plan and by the severity of the issue.